**Q: What happens if I log out of Claude Code and the server never confirms that my login was revoked?**

Since Claude Code 2.1.326, both `/logout` and `claude auth logout` in the terminal retry revoking the login. If the server still doesn't confirm the revocation, Claude Code tells you where you can revoke it yourself. This improvement was listed for the terminal, and it covers the slash command used inside a session as well as the `claude auth logout` command.